Priya maintains a monorepo in which the web team and the platform team each wrote release instructions for Claude Code, and both named their folder `deploy`. She is about to ask the web team to rename theirs so that one doesn't hide the other.

No rename is needed. These folders are skills: each holds a `SKILL.md` file of instructions. When a nested skill's directory name matches another skill's name, Claude Code keeps both available.

```text
.claude/skills/deploy/SKILL.md            ->  /deploy
apps/web/.claude/skills/deploy/SKILL.md   ->  /apps/web:deploy
```

Typing `/deploy` runs the root skill. The directory-qualified `/apps/web:deploy` runs the nested skill on its own, and its description names the directory it applies to. In a session started at the root, the nested skill loads the first time Claude reads or edits a file in `apps/web/`, and Priya can't invoke it by name until then.